**`anthropic.messages.tool_runner` span**

`anthropic.messages.tool_runner` is an OpenTelemetry span of kind `INTERNAL` that the Anthropic SDK emits for the Messages tool runner's loop. Its parent is whichever span is current in the application when the loop starts, and it has no parent if no span is current. Two kinds of children appear beneath it: one `anthropic.messages.create` span per request in the loop, and one tool span per tool use that the runner runs.